A reporting script at a nonprofit fails on its date column because the volunteer who wrote it expected whole seconds. It reads the output of List Code Artifacts, the Compliance API endpoint from Anthropic at `GET /v1/compliance/apps/code/artifacts` that lists Artifacts under a parent organization. In the example response, timestamps are UTC date-time strings with microseconds, ending in `Z`:

```json
{
  "updated_at": "2025-03-14T09:05:17.456789Z",
  "versions": [
    { "created_at": "2025-03-12T18:22:41.123456Z" }
  ]
}
```

His parser needs to accept six fractional digits and read the values as UTC. It must also tolerate null: `updated_at` is null for Artifacts published before that field was recorded, and a version's `created_at` is nullable too. Folder changes such as sharing or moving can alter `read_mode`, the viewing setting, without changing `updated_at`.